The output-artifact slot of the full `/claude-api hillclimb` report viewer shows something the model produced during an eval case, rendered below the turn that produced it. The runner fills it by adding `attachments` to that turn in the trace, the JSON list of conversation turns. The entry only points at a file, so the file must also be written to disk under the variant directory, which is `v2/` in this example, with `ref` relative to the flow root.

```json
{"role":"assistant","content":"...","attachments":[{"kind":"html","ref":"v2/out/case_3.html"}]}
```